Taking a resource out of a Claude Managed Agents session leaves the session in place, and Claude Platform on AWS treats the call as an update. `DELETE /v1/sessions/{id}/resources/{id}` needs the `UpdateSession` IAM action, not `DeleteSession`. That same action authorizes `POST /v1/sessions/{id}/resources` and `POST /v1/sessions/{id}/resources/{id}`. A principal that only views resources, through `GET /v1/sessions/{id}/resources` or `GET /v1/sessions/{id}/resources/{id}`, needs `GetSession`.